**Two resource groups, two credential sets in the Anthropic Terraform provider**

Managed Agents resources and organization resources accept different credentials when the Anthropic Terraform provider targets the Claude API. The Managed Agents group (agents, environments, vaults, skills, memory, deployments) works with a federation rule that has the `workspace:developer` OAuth scope, a login with the default scopes, or a workspace-scoped Developer API key. The organization group (workspaces, members, service accounts, federation resources, external keys, OpenTelemetry destinations) works with a federation rule that has `org:admin` or a login made with `--scope org:admin`. No organization resource accepts a workspace-scoped Developer API key.